# Decision Guide: Choosing a Model with the scvi-tools Skill

The scvi-tools skill of the Bio-Research plugin (GitHub repository anthropics/knowledge-work-plugins) includes a model selection guide that matches each single-cell data type to one deep learning model. Begin with the data in hand, then open the matching file in the skill's `references/` folder.

**Is the data scRNA-seq?** Choose scVI for unsupervised integration, differential expression and imputation. When the scRNA-seq data comes with labels, choose scANVI, whose primary uses are label transfer and semi-supervised integration. Batch correction with either model is covered in `scrna_integration.md`, and scANVI reference mapping is covered in `label_transfer.md`.

**Does it pair RNA with protein?** That is CITE-seq data, and totalVI handles it for multi-modal integration and protein denoising. Read `citeseq_totalvi.md`.

**Is it scATAC-seq?** PeakVI analyzes chromatin accessibility, and its file is `atac_peakvi.md`.

**Does it pair RNA with ATAC?** Multiome data goes to MultiVI for joint modality analysis, described in `multiome_multivi.md`.

**Is it spatial data with an scRNA reference?** DestVI performs cell type deconvolution, and `spatial_deconvolution.md` explains the workflow.

**Is the goal RNA velocity?** veloVI models transcriptional dynamics, as set out in `rna_velocity_velovi.md`.

**Does the data span different technologies?** sysVI applies system-level batch correction, and `batch_correction_sysvi.md` holds the advanced batch methods.

Query-to-reference mapping has its own file, `scarches_mapping.md`. Three further files are general: `data_preparation.md` covers formatting data for any model, `environment_setup.md` covers installation, GPU and version information, and `troubleshooting.md` collects common issues and solutions.